**Q: Which settings should we look at before piloting unified Claude on Claude Enterprise?**

Checking settings is the second of the four rollout stages for unified Claude, the experience that merges chat and Cowork. It follows the start of the security review and comes before the pilot. Admins review six areas:

- Network egress
- Connectors
- Sharing
- Remote control
- Approvals
- Efficient mode

Two settings also need to be confirmed as on: **Chat** and **Cloud code execution and file creation**. Pay attention to network egress during this pass, because **Allow network egress** is off by default for Enterprise, and it is the setting to check when Claude can't reach a website during a task.